**Stop babysitting the terminal**

Kofi builds game tools and likes to sketch levels while Claude Code works. He flips back to the terminal every few minutes, and he often finds that Claude has been sitting on a question or an approval for a while.

The `Notification` hook event in Claude Code solves this. A hook is a shell command run at a lifecycle event, and Claude Code fires `Notification` when Claude is waiting for input or permission. With a desktop notification command attached to that event in `~/.claude/settings.json`, Kofi can work on something else until he is called.

The entry's `matcher` field controls how often it fires. Left empty, as `"matcher": ""`, the hook runs for all notification types. Set to one notification type, such as `permission_prompt` or `idle_prompt`, it runs only for that one.